**How to Start Using the Microsoft Dataverse Plugin**

This guide covers first use of the Microsoft Dataverse plugin, which connects a coding agent to Microsoft Dataverse and is listed in the Claude plugin marketplace. Its listing says that the plugin aims to make Dataverse accessible, secure, and easy to operate for developers and business users alike.

**Step 1: Install.** Add the plugin to the agent.

**Step 2: Connect.** Give the agent this prompt:

```
Connect to Dataverse
```

The prompt begins a setup that runs one time. During that setup the Dataverse CLI (a command-line tool) is installed, authentication is managed, and the MCP (Model Context Protocol) server is registered.

**Step 3: State a goal.** Once the connection exists, requests are written in plain English.

For work on data, the listing offers three sample requests. The first retrieves records, the second loads a file, and the third removes old records in bulk:

- "Show me my open deals over $100K closing this quarter"
- "Import this CSV into the contacts table"
- "Bulk delete activities older than 2024"

Three further samples deal with structure, packaging, and administration, in that order:

- "Create a customer feedback table with name, rating, and comment columns"
- "Pull the schema and pack it into a solution"
- "Add a teammate to the sales team on the dev environment"

All six samples describe a result in everyday words, and none of them names the tool that should carry it out.